`/discord:configure` is the command in the Claude Code Discord plugin that gives the plugin's MCP server its bot token. The token follows the command:

```
/discord:configure MTIz...
```

Running it writes `DISCORD_BOT_TOKEN=...` to `~/.claude/channels/discord/.env`. Two alternatives exist: writing that file by hand, or setting the variable in the shell environment. A value set in the shell takes precedence.